**Streaming feels slow with extended thinking on, since all that reasoning text comes down the wire. Any setting for that?**

Yes, the `display` field, which was added to extended thinking in the Claude API on March 16, 2026. Setting `thinking.display: "omitted"` left the thinking content out of responses, and its stated purpose was faster streaming. The response still included thinking blocks, but with an empty `thinking` field and the `signature` preserved for multi-turn continuity. Treat it as a speed setting rather than a cost setting: billing was unchanged when the thinking content was omitted, so hiding the text did not lower what a request cost.